A bookkeeper at a nonprofit expected the organization's Claude bills to be pulled from a saved card, but no charge has appeared on the card statement. The organization is on a sales-assisted Claude Enterprise plan, where invoices aren't charged automatically to a saved card. Every invoice, including the seat invoice and each monthly usage invoice, is emailed to the organization's billing contact with a secure payment link. The payment terms are printed on the invoice itself. The bookkeeper should find out who the billing contact is, locate the invoice email in that person's inbox, read the terms, and pay through the link. If the nonprofit wants future invoices charged to a card automatically, its Anthropic account manager can arrange that, and the card is then charged on the invoice date.